**So localStorage is fine for the Zoom token in my demo, but I should move it before production, right?**

Right. In the in-app OAuth flow described by the Team Chat OAuth setup example of the Zoom plugin for Claude (anthropics/knowledge-work-plugins), the last step has the callback page store the token in app storage and then redirect back to the app. What counts as app storage depends on the stage. For a demo, the example suggests localStorage in the browser. For production, it points to a server session or a database. Its flow summary also says that Zoom Team Chat API tokens are stored per user.